**Spelling out which Markdown is allowed and which isn't**

*I don't want zero Markdown from Claude in our engineering docs, just less. Can a prompt draw that line?*

A detailed formatting prompt can. Name what stays, what to avoid, and when exceptions apply:

````text
Reserve markdown primarily for `inline code`, code blocks (```...```), and simple
headings (## and ###). Avoid using **bold** and *italics*.

DO NOT use ordered lists (1. ...) or unordered lists (*) unless: a) you're presenting
truly discrete items where a list format is the best option, or b) the user explicitly
requests a list or ranking
````

Explicit guidance like this gives you more control than a one-line rule. The trade-off depends on the model: this much strictness can suppress structure your content needs. Claude Fable 5.1, for one, already formats sparingly, so remove or shorten the rule there.